**I keep several spaces in Orla. Can I let Claude into just one, and how do I know the connection request is coming from where I think it is?**

Both points are handled on the consent screen that appears when you connect Orla to Claude. There you tick which spaces the connection may see, so ticking a single space limits its reach to that one. The same screen shows the two hosts that were actually verified: the host that the request came from, and the host that your browser will be sent to.